Sometimes the inference provider returns no verdict on a shell command in a **Manual** mode Claude tab session of Claude Desktop on 3P with Amazon Bedrock, version 19.39161.1 or later. The default is to execute the command, although Claude may refuse when the content of the request, such as excessive length, blocked the review. An administrator who wants the user consulted beforehand sets `Bash` to `"ask"` in the key that governs this case, `builtinToolPolicy`.